**Q: New here. Claude Opus 5.5 gave me thorough document reviews, but Claude Opus 5.6 occasionally skips points. Can I get the depth back?**

Claude Opus 5.6 writes more concisely than Claude Opus 5.5, and in rare cases that is too terse for detailed work like legal review. If you need more, add this to your system prompt:

```text
Do not set yourself a word, page or item target. Keep each point tight, but never shorten the work by leaving points out: the reader uses it as the full record and will not re-read the sources, so anything omitted is lost to them. Keep any summary short and let the body run as long as the material needs.
```

Individual points and the summary stay brief, while nothing gets cut. It makes responses longer and costlier, so use it only where needed.